**Q: I've been a tech for twenty years and sometimes the right answer isn't in any ticket. I take it the Claude for Manufacturing skill drops any cause it can't tie to a past work order?**

It keeps them. In the breakdown-diagnosis skill of Anthropic's Claude for Manufacturing plugin, a candidate cause with no citation is not omitted, because, as the skill puts it, "an experienced hunch is worth stating." It is labelled as a guess and marked as reasoning rather than evidence.

Where history exists, the skill cites the actual work order numbers and close-out notes behind each candidate. That lets the technician read what was done last time instead of taking a ranked list on trust, and the label shows which candidates have no such record behind them.